Shortening the prompt seemed the obvious way to make a shift-roster solver for a bakery chain cheaper, since the prompt was four times as long as the answer. The developer spent a day trimming it before checking where the money went.

Consider a request to Claude Opus 5.5, priced in USD at $4 per million input tokens and $20 per million output tokens. Thinking, the reasoning Claude does before it answers, is billed as output:

| Part | Tokens | Billed as | Cost |
| --- | --- | --- | --- |
| Prompt | 2,000 | Input | $0.008 |
| Thinking | 3,000 | Output | $0.06 |
| Answer | 500 | Output | $0.01 |

The thinking costs more than the prompt and answer combined. It also reappears: when a manager asks for a swap on the next turn, the 3,000 thinking tokens come back as input along with the prompt and the answer.